**Contextual masking (Zoom plugin, Form Completion Assistant)**

Contextual masking is the privacy pattern that varies the masked CSS selectors by form step. The Form Completion Assistant use case, in the partner-built Zoom plugin of Anthropic's knowledge-work-plugins repository, illustrates it with a four-step loan form. It notes that updating the Zoom Cobrowse SDK's settings dynamically requires re-initialization in the current SDK version.

```javascript
function updateMasking(stepNumber) {
  const maskingRules = {
    1: ".none",              // No masking on basic info
    2: ".ssn, .dob",         // Mask ID fields
    3: ".account, .routing", // Mask financial fields
    4: ".none"               // No masking on loan details
  };
}
```